A master services agreement, years of amendments and a stack of side letters: a telecom vendor-management tool must describe them all in one brief. Pasted together they surpass Claude's context window, so the developer has been cutting off the end of the text before calling Claude Opus 5.6 through the Claude API, and the latest amendments vanish.

Meta-summarization handles this without discarding anything. It is a chunking method for long documents, or many related documents at once, that exceed the context window. It has three steps:

1. Break the text into smaller, manageable chunks.
2. Have Claude summarize each chunk separately.
3. Combine the chunk summaries into a final meta-summary of the whole.

Anthropic's Python example uses chunks of 20,000 characters and one last request to Claude that merges the chunk summaries into a coherent overall summary.